**17 U.S.C. § 107: the four fair-use factors**

Section 107 of Title 17 gives four fair-use factors, which the infringement-triage skill (ip-legal plugin, anthropics/claude-for-legal) says are analyzed as a whole. The first is the purpose and character of the use, covering transformativeness and commercial versus non-commercial use. The second is the nature of the copyrighted work, meaning factual or functional versus creative. The third is the amount and substantiality of the portion used. The fourth is the effect on the market for the original.